**Where else does Claude's refusal category show up? I only found it on the messages endpoint.**

A refusal category is the label that says which kind of safeguard declined a request. The Claude API reference lists it as `refusal_stop_details.category` on `messages`, and two other places carry the same set of values:

- `trigger.category`, on a `fallback` block
- `stop_details.category`, on a Managed Agents idle event

Since all three fields draw on one vocabulary, a single mapping from category to behavior can serve all of them. Keep that mapping open-ended. New category values can be added, so a parser built around a closed list needs a default path for strings it doesn't recognize.